**Inspecting an environment's self-hosted work from Go**

A Go program can look at an environment's self-hosted work as individual items or as queue statistics. The items come from GET /v1/environments/{environment_id}/work as a `*pagination.PageCursor[anthropic.BetaSelfHostedWork]`. The statistics come from GET /v1/environments/{environment_id}/work/stats as an `*anthropic.BetaSelfHostedWorkQueueStats`. With the Anthropic Go SDK, pass the environment ID to the beta method `client.Beta.Environments.Work.List` for the former and to `client.Beta.Environments.Work.Stats` for the latter.

```go
// params is an anthropic.BetaEnvironmentWorkListParams
page, err := client.Beta.Environments.Work.List(ctx, environmentID, params)

// query is an anthropic.BetaEnvironmentWorkStatsParams
stats, err := client.Beta.Environments.Work.Stats(ctx, environmentID, query)
```